An IT administrator at a surveying firm is asked by field staff how they will log in to a new memory tool for their AI agents, and whether the company login will work. The tool is Emem, a plugin in the Claude marketplace. Its listing says that users sign in at the moment they connect, and it gives four ways to do so: a passkey, Google, GitHub, or the company's single sign-on. The administrator can tell staff that the firm's single sign-on is among the listed options, and that a contractor could instead use a passkey, Google or GitHub. Emem's listing also says notes, files and observations are kept private to the user's account.